**`claude_skill_auto_disabled` (Claude Compliance API)**

`claude_skill_auto_disabled` is an activity type in the Claude Compliance API feed at `GET /v1/compliance/activities`, represented by the `ClaudeSkillAutoDisabled` object. It records that a skill which had been turned on for a member automatically was then turned off for them automatically, not by the member. Three fields are required: `actor`, `reason`, which says why the skill was turned off, and `user_id`, the member it was turned off for.